Teams that reach Claude through a cloud provider can also clear old tool results and thinking blocks from growing conversations. On AWS, the options are Amazon Bedrock (including bedrock-runtime) and Claude Platform on AWS. On Google Cloud, both Anthropic managed and Google managed Claude Models qualify. Microsoft Foundry and the Claude API itself complete the list. The feature is called context editing, and each of these platforms supports it at beta status.